**Three customization modes in cowork-plugin-customizer, compared**

The cowork-plugin-customizer skill in Anthropic's knowledge-work-plugins repository handles a request in one of three modes. Two things decide the mode: whether the plugin contains `~~`-prefixed placeholders (template markers that await real values), and how specific the user's request is.

| | Generic plugin setup | Scoped customization | General customization |
|---|---|---|---|
| Placeholders | Present | Absent | Absent |
| Request | Default when placeholders exist | A specific part, such as the connectors or one skill | Broad changes |
| Phase 0 (Gather User Intent) | Does not apply | Applies | Applies |
| Phase 2 todo list | All placeholders found by grep, grouped by theme | Only items for the part the user asked about | Changes identified from the plugin files and the request |

One exception qualifies the first column. A plugin with placeholders defaults to generic setup unless the user explicitly asks to customize a specific part.

Scoped and general customization differ in how widely Claude is told to look. In scoped work, the skill directs Claude to the relevant sections only and rules out scanning the entire plugin or presenting unrelated customization items. In general work, Claude is to read the plugin's files, understand the current configuration, and then ask the user what they would like to change.

Both of those modes share Phase 0. If the request came with free-form context, Claude records it to pre-fill answers in Phase 3, the phase that completes the todo items, and skips any question already answered. If no context was given, Claude asks one short, open-ended question tailored to the request, using AskUserQuestion.